Two friends have just founded a catering company. This month they need a confidentiality agreement for a supplier, a contract for a freelance cook and a letter for their first hire, and they have no documents to start from. The Propper plugin in the Claude marketplace, which handles agreements for e-signature, has a skill for this called `agreement-starter-pack`. It installs a library of ready-to-use agreement templates. The library covers mutual and one-way NDA (non-disclosure agreement), contractor and consulting agreements, SOW (statement of work), MSA (master services agreement), offer letter, waiver, and settlement release. For the founders, that means an NDA template for the supplier, the contractor agreement for the cook and the offer letter for the new employee.